**We added `code` to our Claude Approvals classifier's tools, so I assume it now sees the whole repo, `CLAUDE.md` included. Right?**

Not the whole repo. Listing `code` under `tools` in a custom classifier's `def.yml` lets the run read files beyond the diff. It gets read-only copies of files from two places: the pull request's head and the default branch.

Those copies leave some files out. Examples are `CLAUDE.md`, `AGENTS.md`, `.claude/`, `.mcp.json`, and any file whose name ends in `.pdf`. A prompt that counts on the run picking up guidance from `CLAUDE.md` through `code` won't get it, and because the copies are read-only, the run can't edit any of them. This applies to Claude Approvals in its public beta for Team and Enterprise organizations.